**What does `thread.send()` return? Need the text out of it.**

An ordinary message. Message threads (beta) don't change the Messages API response, so with the Anthropic SDK thread helper you loop over `content` and pick the text blocks as usual. Python:

```python
import anthropic

client = anthropic.Anthropic()
thread = client.beta.messages.thread(model="claude-opus-5-6", max_tokens=16000)
reply = thread.send({"role": "user", "content": "How long does standard shipping take?"})

for block in reply.content:
    if block.type == "text":
        print(block.text)
```

In TypeScript, building the helper with `client.beta.messages.thread({...})` takes no `await`, but every turn does, so the message arrives like this:

```typescript
const reply = await thread.send({ role: "user", content: "How long does standard shipping take?" });
```